A nurse educator browsing Anthropic's GitHub repository anthropics/healthcare opens a consult note full of medications and lung function numbers, and she stops to wonder whether she is reading a real person's chart.

She is not. The file is the sample note shipped with the clinical-note-extract skill, a tool for structured extraction from clinical notes. It sits at `plugins/healthcare/skills/clinical-note-extract/assets/sample-note.md` and opens with this heading:

```
# SYNTHETIC SAMPLE — NOT A REAL PATIENT
```

The identifying lines below it are placeholders: the patient is `[SAMPLE, Synthetic]`, the MRN is `000-SAMPLE`, and the date of birth is `[REDACTED]`. Everything else in the pulmonary consult is made up as well, including the referring Dr. K. Alvarez, the signing Dr. R. Ng, the 2024-03-14 date of service and every test value.